`client.beta.messages.create` is the Python SDK call for showing progress updates, Claude's notes between tool calls (beta). The request sets the display value and beta, and a loop prints each block by type. Here `tools` and `messages` hold the app's tool definitions and conversation.

```python
response = client.beta.messages.create(
    model="claude-opus-5-5",
    max_tokens=16000,
    thinking={"type": "adaptive", "display": "updates"},
    betas=["thinking-display-updates-2026-08-18"],
    system="Before each tool call, say what you found and what comes next.",
    tools=tools,
    messages=messages,
)

for block in response.content:
    match block.type:
        case "thinking" if block.thinking:
            print(f"Update: {block.thinking}")
        case "tool_use":
            print(f"Tool call: {block.name}")
        case "text":
            print(block.text)
```